PlaceCall is a plugin listed in the Claude marketplace on claude.com. It makes phone calls to US businesses with an AI caller. Its listing gives examples of such calls: booking a table, an appointment or a restaurant reservation, or asking the business a question. The user confirms each call, and PlaceCall returns what the business said.